`GIT_ALLOW_PROTOCOL` lists the remote protocols that git may use. Anthropic's example `post-session` hook, which a Claude Code self-hosted runner executes at session end, sets it near the top of the script:

```bash
export GIT_ALLOW_PROTOCOL=${GIT_ALLOW_PROTOCOL:-https:http:ssh}
```

With this line, git in the hook works only with HTTPS, HTTP and SSH remotes. The value is a fallback: when the runner's environment already carries a non-empty list of its own, the script keeps that list. Self-hosted environments are in public beta on Team and Enterprise plans.